**How to move an application from Claude Sonnet 5.5 to Claude Sonnet 5.6**

Claude Sonnet 5.6 (`claude-sonnet-5-6`) launched on December 21, 2026, for well-scoped coding, agent, and enterprise workloads. Input costs $2 USD per million tokens (MTok) and output costs $10 USD per MTok. Changing the model ID may not be enough, because code written for Claude Sonnet 5.5 can break on the new model. Take these steps first.

1. **Find code that turns thinking off.** Claude Sonnet 5.6 always has thinking on, so such code is one of the patterns that can break.
2. **Find code that rewrites a conversation.** Edits to the system prompt, to the tools, or to earlier messages in a conversation can also fail after the switch.
3. **Pick an effort level.** The effort setting defaults to `high` on Claude Sonnet 5.5 and to `medium` on Claude Sonnet 5.6. If your results depend on the old default, try several levels and set one explicitly.
4. **Add a progress indicator.** On Claude Sonnet 5.6, summaries of the model's thinking arrive after the reasoning ends. An interface that displays them live needs another way to show activity.
5. **Handle `schema_enforcement_failed`.** On models later than Claude 5.5, a response that uses structured outputs or strict tool calls can, in rare cases, end with this new stop reason. It signals that the output didn't match your schema. Add a branch for it and update your SDK before you change models.
6. **Work through the Claude Sonnet 5.6 migration checklist.** The breaking patterns above are examples, so go through the checklist before you switch.